Availability of Claude Managed Agents self-hosted sandboxes spans three platforms, always through the Managed Agents API, always in beta, and always for all models:

- Claude API
- Claude Platform on AWS
- Claude Models on Google Cloud (Anthropic managed)

The third platform has a condition attached. There you write your own worker, the process on your infrastructure that claims sessions and runs their tool calls, and it calls the Environments Work endpoints.